**Where does the Claude Code iMessage plugin save its access settings, and what happens if I haven't made that file yet?**

The iMessage channel plugin for Claude Code, published in the anthropics/claude-plugins-official repository, keeps its access configuration in one file: `~/.claude/channels/imessage/access.json`.

You do not need to create it before using the plugin. When the file is absent, the plugin acts as though the policy were `allowlist` with empty lists. In that state only self-chat passes, meaning the messages you send to yourself from a device signed into your Apple ID. Texts from other people are dropped silently until you add their handle. The `/imessage:access` skill commands edit this file, for example:

```
/imessage:access allow +15551234567
```